Companies with several Anthropic organizations have a choice to make before linking an AWS account for zero data retention (ZDR) on Amazon Bedrock, and there's no self-service way to remove the AWS link later. The deciding question is where your user profiles are, the profiles whose IDs you send on end customers' requests. When they're in an organization on the Claude API, use that organization. Should they be on Claude Platform on AWS instead, your Anthropic account team is who to ask about getting ZDR.